**Must my CI script perform the token exchange itself and track expiry before calling Claude?**

The Anthropic SDK does both. In a GitHub Actions job where the Workload Identity Federation (WIF) variables are set (`ANTHROPIC_FEDERATION_RULE_ID`, `ANTHROPIC_ORGANIZATION_ID`, `ANTHROPIC_SERVICE_ACCOUNT_ID`, `ANTHROPIC_WORKSPACE_ID` and `ANTHROPIC_IDENTITY_TOKEN_FILE`), create the client without credentials. In Python:

```python
import anthropic

client = anthropic.Anthropic()

message = client.messages.create(
    model="claude-opus-5-6",
    max_tokens=1024,
    messages=[{"role": "user", "content": "Draft a release summary"}],
)
print(next(block.text for block in message.content if block.type == "text"))
```

The client reads GitHub's JWT from the file named by `ANTHROPIC_IDENTITY_TOKEN_FILE` and exchanges it on the first request to the Claude API. It caches the Anthropic access token it receives and refreshes that token automatically before expiry. An earlier step in the job must have written the JWT to the file.